The Meeting Request Extractor, a TypeScript listener in the Claude Agent SDK email agent demo, builds its notification text from fields that Claude may not have returned. It puts the candidate lines in an array, removes empty entries with `.filter(Boolean)` and joins the rest with newlines. A missing date, time or location drops that line, while a missing title becomes "Untitled". Here `details` is the result of `context.callAgent`.

```typescript
const meetingInfo = [
  `📅 Meeting: ${details.title || "Untitled"}`,
  details.date && `Date: ${details.date}`,
  details.time && `Time: ${details.time}`,
  details.location && `Location: ${details.location}`
]
  .filter(Boolean)
  .join("\n");
```